# Worked Example: Scheduling Cold Outreach to a Trades Business

Suppose an owner wants to contact an electrical contractor who has never heard from them, following the outreach-composer skill in Anthropic's Small Business plugin. The skill's cold sequence sends messages on days 0, +4, +11 and +21.

**Choosing the hour.** The skill says to send when the recipient reads, not when queuing is convenient. Its window for trades and field services is 6–8 am or after 5 pm, so the owner picks 7 am. An office or professional services prospect would call for 8–10 am Tuesday to Thursday, a retail or hospitality prospect for mid-morning and never a weekend, and a healthcare practice for early morning before the clinic opens.

**Choosing the day.** Monday morning and Friday afternoon are ruled out for all audiences because neither gets read. Starting on a Friday at 7 am places day +4 and day +11 on Tuesdays and day +21 on a Friday morning, which clears both exclusions.

**Writing the last message.** Day +21 is a close-out of 40 words at most, along the lines of "I'll leave it here, reach out anytime." The skill says this message earns more replies than any of the middle ones because it takes the pressure off.

**Handling each outcome.**

- If the first email hard-bounces, the sequence stops and the contact is marked bad so that no other skill retries it.
- If the contractor replies, the sequence stops and passes to the owner.
- If the contractor asks to be removed, outreach stops permanently and the request is recorded.
- If all four messages get no engagement, nothing further is sent, since the skill holds that a fifth does not convert and just annoys.